**Checking something: under Anthropic's xlsx skill, a sample row goes into a new fill-in template but not into a file I hand over for editing. True?**

True. The xlsx skill in Anthropic's anthropics/skills repository treats the two cases differently. When Claude creates a workbook for someone to fill in, the skill requires two aids: a short legend that names which cells to edit, and one example row of realistic values showing the expected format. For a file that Claude was asked to edit, the skill says never to add such a row. The example row is therefore limited to fill-in workbooks that Claude builds itself.